**Q: I built a Claude plugin that the whole company could use. Should I share it or publish it? They sound like the same thing to me.**

They differ in who gets the plugin and who controls it. Sharing gives it to specific people (Team and Enterprise plans) or groups (Enterprise plans), and you remain in control of it. Publishing, available on Team and Enterprise plans, submits the plugin to your organization's library so that anyone in the organization can install it, and from then on the organization manages it.

For company-wide reach, publishing fits, as long as you're comfortable handing the plugin over. It has to be a plugin you uploaded or created yourself in Customize. If you want to keep control and only a few colleagues need it, share it.